**How do I get Claude Code to read the CLAUDE.md in a shared config folder I add with `--add-dir`? Ideally permanently.**

Set the `CLAUDE_CODE_ADDITIONAL_DIRECTORIES_CLAUDE_MD` environment variable. The `--add-dir` flag grants access to a directory outside your working directory, but memory files such as CLAUDE.md aren't loaded from it unless this variable is on:

```bash
CLAUDE_CODE_ADDITIONAL_DIRECTORIES_CLAUDE_MD=1 claude --add-dir ../shared-config
```

Written inline like that, in Bash or Zsh, the variable lasts for that single launch only. Since you want it permanently, add `CLAUDE_CODE_ADDITIONAL_DIRECTORIES_CLAUDE_MD` to the `env` block in `~/.claude/settings.json`, which keeps it on for every Claude Code session.